A computer science lecturer writing a lower-bound argument gets feedback that students could not tell which assumption was the false one or where it broke. One student also asks why a count of objects is bounded by a fraction.

The style conventions of Anthropic's math-olympiad plugin, taken from Aletheia samples and listed in `presentation_prompts.md`, cover both. A contradiction proof states the false assumption plainly ("Suppose, for contradiction, that…") and flags the collision plainly ("We are led to the contradiction $0 > 0$."). For the fraction, the convention is that integer bounds earn the ceiling, the rounding up to an integer: if d ≥ n/k and d is an integer, write d ≥ ⌈n/k⌉. The file calls this "Free sharpness." In LaTeX the sharpened bound reads:

```latex
$d \ge \lceil n/k \rceil$
```